# Code review: a skill-loading tool with no server input

**Change under review.** A Model Context Protocol (MCP) host application adds a tool that lets the model load Agent Skills (directories with a `SKILL.md` of instructions). The tool takes only a URI, the registry behind it is indexed by skill name, and the older name-keyed loader for local skills stays as a second tool. The comments below follow the host sketch in SEP-2640, the MCP Skills Extension (created 2026-04-23, Final), which is illustrative and non-normative.

**1. A URI alone is ambiguous.** Two connected servers may both serve `skill://refunds/SKILL.md`. The sketch resolves this with a required `server` input:

```json
{
  "name": "read_skill",
  "description": "Load a skill's SKILL.md into context.",
  "inputSchema": {
    "type": "object",
    "properties": {
      "server": {
        "type": "string",
        "description": "Name of the connected MCP server"
      },
      "uri": { "type": "string", "description": "The skill's SKILL.md URI" }
    },
    "required": ["server", "uri"]
  }
}
```

Per-server URI prefixes or session scoping are acceptable substitutes, but the change needs some disambiguation strategy.

**2. Index by identity.** Names collide both within one origin and across origins. Key the registry on origin and `SKILL.md` URI together, never on name. When names clash, qualify them for display and keep both entries; loading is then unaffected by the collision.

**3. Merge the two loaders.** Extend the existing name-keyed tool to accept `server` and `uri` instead of shipping a parallel one. A reserved `server` value can stand for the local origin, with the `SKILL.md` path passed as `uri`. Identity keying also means a URI supplied by the user, by server instructions or by another skill's `SKILL.md` goes straight into the tool, without translation to a display name.

**4. Keep activation in one place.** In the sketch only `read_skill` activates a skill. The general `read_resource` tool can return the same `SKILL.md` content, yet that call does not load the skill.